A developer working on a C# game narrative tool is trying out beta features of the Claude API. He is looking for the constant values shared across those features, has searched the beta message types without success, and is about to start downloading SDK source to find them.

The Anthropic C# SDK places shared beta constants in the `Anthropic.Models.Beta` namespace. It is distinct from two neighbors with similar names. `Anthropic.Models.Beta.Messages` contains the beta endpoint's types, such as `BetaMessage`, and `Anthropic.Helpers.Beta` contains `BetaToolRunner` and other beta helper utilities. A file that uses the constants alongside beta message types imports each namespace:

```csharp
using Anthropic.Models.Beta;           // shared beta constants
using Anthropic.Models.Beta.Messages;  // beta-endpoint types
```

The first line is the one his narrative tool was missing.